**Handover memo: who owns what in the Okta token module**

To the developer inheriting our Claude API integration: the service authenticates with Workload Identity Federation (WIF), exchanging an Okta JWT for a short-lived Anthropic access token. The work is split between our code and the Anthropic Python SDK.

**Our part.** We maintain the token provider, a function that takes no arguments and returns a string. Its body is:

```python
response = httpx2.post(
    f"{os.environ['OKTA_ISSUER']}/v1/token",
    data={
        "grant_type": "client_credentials",
        "scope": "anthropic.access",
        "client_assertion_type": "urn:ietf:params:oauth:client-assertion-type:jwt-bearer",
        "client_assertion": build_signed_client_assertion(),
    },
)
response.raise_for_status()
return response.json()["access_token"]
```

We also maintain `build_signed_client_assertion()`. It produces the RFC 7523 JWT sent as `client_assertion`, signed with the private key of our Okta app. The assertion travels with `client_assertion_type` set to `urn:ietf:params:oauth:client-assertion-type:jwt-bearer`, so keep the two fields together when editing.

**Configuration.** `OKTA_ISSUER` appears in the code above. The credentials object draws on `ANTHROPIC_FEDERATION_RULE_ID`, `ANTHROPIC_ORGANIZATION_ID` and `ANTHROPIC_SERVICE_ACCOUNT_ID`. Those four are looked up with `os.environ[...]`, while `ANTHROPIC_WORKSPACE_ID` is fetched with `os.environ.get(...)`.

**The SDK's part.** We pass the function to `identity_token_provider` on `WorkloadIdentityCredentials`, and the SDK calls it when the Anthropic access token approaches expiry.

**If the service is rewritten.** Each SDK names this option differently. Rust uses `.identity_token()`, C# uses `IdentityTokenProvider`, and TypeScript uses `identityTokenProvider`. In Go it is `option.WithFederationTokenProvider()`, in PHP `identityProvider`, and in Java `IdentityTokenConfig`.